The status under `programs.efs` on a user profile, read as `programs.efs.status` or as `Programs.Efs.Status` in C# and Go, carries Anthropic's Enterprise Frontier Safeguards (EFS) decision about a customer.

- `pending`: not decided.
- `active`: approved. The platform continues only once the `storage` and `human_review_exemption` features are `active` as well.
- `rejected`: declined or withdrawn. Marking the user profile again doesn't change this.